Owen looks after the plugin marketplace that his publisher's editorial department uses in Claude Enterprise. He wants a page showing only that collection, and his draft code fetches every Plugin in the organization and throws most of them away.

The `marketplace_id` query parameter of List Plugins (`GET /v1/organizations/plugins`) in the Claude API narrows the result to the Plugins in one plugin marketplace. The value is the marketplace's ID, which is prefixed `marketplace_`. Owen adds it to the URL:

```bash
curl 'https://api.anthropic.com/v1/organizations/plugins?marketplace_id=marketplace_01HxQ3v9KpZ2mTn8RwLc4Ys7' \
    -H 'anthropic-version: 2026-10-21' \
    -H "Authorization: Bearer $ANTHROPIC_API_KEY"
```

The parameter is optional. As with the whole Plugins API, the endpoint works for Claude Enterprise organizations only, and not for Claude Platform (Claude Console) organizations or organizations with HIPAA readiness enabled.